# Design Note: What the Anthropic Python SDK v1 Removed, and What Replaces It

The upgrade from 0.x to v1 of the Anthropic Python SDK deletes several kinds of surface, each for its own reason.

**A legacy endpoint.** Support for the Text Completions API is gone. That covers `client.completions.create()`, which called `/v1/complete`, the types `Completion` and `CompletionCreateParams`, and the constants `anthropic.HUMAN_PROMPT` and `anthropic.AI_PROMPT`. The Messages API serves every current model and has been the recommended interface since 2023.

**Unused aliases.** The top-level names `anthropic.Transport` and `anthropic.ProxiesTypes` merely pointed at `httpx` types. The SDK is now built on `httpx2`, so use `httpx2.BaseTransport`, `httpx2.AsyncBaseTransport` and `httpx2.Proxy` directly, or a proxy URL string.

**Parameters that the API deprecated.** `temperature`, `top_p` and `top_k` left `messages.create()`, `messages.stream()`, `messages.parse()`, the matching `beta.messages` methods and `beta.messages.tool_runner()`. Supplying one is a `TypeError` that a type checker also catches. Deleting them is the usual fix because current models do not use them; older models that still do can receive them through `extra_body`. Likewise, `output_format` left `beta.messages.create()`, `beta.messages.count_tokens()` and batch request params in favour of `output_config`.

One edit can cover both parameter removals. `Order` is an application-defined model class:

```python
# 0.x
client.beta.messages.create(
    ...,
    temperature=0.2,
    output_format={"type": "json_schema", "schema": Order.model_json_schema()},
)

# v1
client.beta.messages.create(
    ...,
    output_config={"format": {"type": "json_schema", "schema": Order.model_json_schema()}},
)
```

As an alternative, `client.beta.messages.parse(..., output_format=Order)` generates the schema and parses the result.